The procurement lead at a logistics software firm has been asked whether the company can turn on automated bug-hunting for its pull requests, and whether that requires joining an early program. The product her engineers mean is Code Review in Claude Code, which sends a team of agents to examine each pull request. Anthropic introduced it on March 9, 2026, and it is now generally available for Team and Enterprise plans. Her first step is to check which plan the firm holds. If it is Team or Enterprise, an admin can enable Code Review in the Claude Code settings, install the GitHub App and choose the repositories that should get reviews.